**Code that ran fine for months now gets `not_found_error` from the Claude API, and nobody touched it. What happened?**

With unchanged code, first check whether the model ID has been retired, because a retired ID returns HTTP 404 `not_found_error`. There are three other causes to rule out. The model may exist but not be available to your organization. The endpoint you're calling may be invalid. Or a configuration value may hold a typo in the ID, such as `claude-sonnet-4.6` with a dot where the correct form is `claude-sonnet-4-6`. A 404 is not retryable, so fix the ID or the endpoint. `GET /v1/models` shows which models your organization can use.